`key_secret` and `kms_key` are self-hosted Claude Managed Agents settings that keep the agent identity private key, which signs the tokens naming agents, out of files. With `key_secret`, the server relies on your secret manager for the key. With `kms_key`, it relies on AWS KMS or Google Cloud KMS.